**Tool reference: the Clear Street Studio connector for Claude**

The Claude marketplace listing for Clear Street Studio, a connector to a user's Clear Street accounts, names 24 tools. Each one carries the prefix `studio-public-api.`, so the full name of `get_account` is `studio-public-api.get_account`. The groups below are arranged by subject and omit the prefix.

Accounts and entities (8 tools):

```
get_account
get_entity
get_account_pnl_summary
get_entity_pnl_summary
fetch_account_activity
fetch_account_real_time_activity
fetch_entity_activity
fetch_entity_real_time_activity
```

Margin (5 tools):

```
get_regt_margin
create_regt_margin_simulation
get_portfolio_margin
get_portfolio_margin_details
get_market_maker_margin
```

Positions and orders (2 tools):

```
get_position
get_order
```

Digital assets (2 tools):

```
get_digital_asset_order
get_digital_asset_trade
```

Event contracts (3 tools):

```
get_event_contract_order
get_event_contract_trade
get_event_contract_cash_balance
```

Inventory and locates (2 tools):

```
get_inventory
get_locate_order
```

Elections (2 tools):

```
get_election
get_election_withdrawal
```

Three verbs begin these names. Four tools start with `fetch`, and all four concern activity. One starts with `create`, namely `create_regt_margin_simulation`. The remaining 19 start with `get`.

In the accounts and entities group, every account tool has an entity counterpart with a matching name, such as `get_account_pnl_summary` and `get_entity_pnl_summary`.

The listing describes the connector as a whole as read-only. It states that the connector can't place orders, move cash or change the user's accounts.